Each morning, a food-truck finder sends the day's lineup PDF for Claude to answer questions from. The lineup is worthless by tomorrow, so the developer runs a background timer that remembers every upload and removes it 24 hours later.

The Claude Files API can give a file its own lifetime. Passing `expires_in_seconds` at upload sets the expiry, counted from the moment of upload. One day is 86,400 seconds. With Python SDK 0.124.0 or later and no beta header:

```python
import anthropic
from pathlib import Path

client = anthropic.Anthropic()
lineup = client.files.upload(
    file=Path("lineup.pdf"),
    expires_in_seconds=86400,
)
print(f"Expires at: {lineup.expires_at}")
```

The value cannot be changed later, so a lineup extended to two days cannot have its expiry pushed back. Allowed values are whole numbers from 3,600 to 7,776,000. A message that references an expired file fails, and expiry is not a guaranteed-deletion control.